# Decision guide: first-block loop or every-block loop for Claude tool use

Two hand-written loop styles appear in Anthropic's tutorial on building a tool-using agent with the Claude API, both in Python with `claude-opus-5-6`. They differ in how many `tool_use` blocks they read from each response. A `tool_use` block is Claude's request to run a tool, and it carries a `name`, a unique `id` and structured `input`.

| | First-block loop | Every-block loop |
|---|---|---|
| `tool_choice` | `{"type": "auto", "disable_parallel_tool_use": True}` on every request | Omitted |
| Reading calls | `next(...)` takes the first `tool_use` block | A `for` loop visits all of them |
| Results per user message | One `tool_result` | All `tool_result` blocks together |

**The first-block loop** is the simpler code. It keeps the same arguments on the opening request and on each follow-up. Here `tools` is the list of tool definitions, `messages` is the conversation history, and `run_tool` is your function that executes a tool.

```python
def ask():
    return client.messages.create(
        model="claude-opus-5-6",
        max_tokens=1024,
        tools=tools,
        tool_choice={"type": "auto", "disable_parallel_tool_use": True},
        messages=messages,
    )

response = ask()
while response.stop_reason == "tool_use":
    tool_use = next(block for block in response.content if block.type == "tool_use")
    result = run_tool(tool_use.name, tool_use.input)
    messages.append({"role": "assistant", "content": response.content})
    messages.append({"role": "user", "content": [{
        "type": "tool_result",
        "tool_use_id": tool_use.id,
        "content": json.dumps(result),
    }]})
    response = ask()
```

**The every-block loop** fits tasks with independent calls, such as looking up two different dates. With `tool_choice` left out, `claude-opus-5-6` might place several `tool_use` blocks in one response when the calls do not depend on each other. Code that reads only the first block would skip the rest. The loop therefore runs each requested tool and returns the whole set of results in a single user message, where every `tool_use_id` equals the `id` of the call it answers.